Hevy in Claude, the marketplace plugin for the Hevy gym workout tracking app, can be used to analyse a user's workout history and give personalised feedback. The listing illustrates this with the prompt "Based on my past 20 workouts on Hevy, what tips can you give me to improve?", a question that Claude answers from the workouts recorded in Hevy.